A command-line script asks Claude Opus 5.6 for a long poem and should print the words as they arrive. In synchronous code with the Anthropic Python SDK, this takes two statements: a `with` block that opens the Claude API stream and a `for` loop inside it. The `with` block calls `client.messages.stream()` and binds the result to `stream`; the loop reads text pieces from `stream.text_stream`.

```python
with client.messages.stream(
    model="claude-opus-5-6",
    max_tokens=64000,
    messages=[{"role": "user", "content": "Write a long poem about rivers"}]
) as stream:
    for text in stream.text_stream:
        print(text, end="", flush=True)
```